**My manager wants to know what moving from Claude Opus 5 to 5.5 does to our per-token rate, and whether we can try fast mode. Any numbers?**

The rate goes down. Claude Opus 5.5 (`claude-opus-5-5`) launched on September 22, 2026 at $4 / $20 USD per MTok (million tokens), while Claude Opus 5 is $5 / $25 USD. That is $1 less on the first figure and $5 less on the second. Fast mode was made available for Claude Opus 5.5 the same day. Give your manager two caveats on that: fast mode was a research preview, and the announcement named the Claude API as where it was available.